**Timeline: how your options change after a 503 on unlink**

When `POST /v1/user_profiles/{id}/unlink` on the Claude API returns `503`, the remedies depend on how much time has passed. This endpoint belongs to Linked billing in Claude Platform OAuth, a Beta Service that can change and might not be suitable for production use. A *connection* is the record that ties a customer's Claude organization to their user profile, and the endpoint normally ends all of your app's connections on that profile.

**The moment of failure.** The call might have ended only some of the connections. Treat the unlink as possibly partial.

**Within a day of the first request.** Repeating the unlink with backoff works. The repeat has a side effect, though. If the customer approved your app again after the failure, that new connection ends as well.

**After a day.** A repeat can answer `200` with an empty `revoked_connection_ids`. That looks like success but proves nothing. The late call doesn't revoke what's left of the connections that the failed request ended, so they can keep OAuth tokens or billing access.

**At any point on this timeline.** Use the other back-end route, a revocation request to `auth.claude.com`. Of the two routes, only this one can end a single connection. Take every `connection_id` that you had stored before the failed call and send one revocation request per ID. This ends whatever remains, has no time limit, and doesn't touch a connection that the customer made since.

For example, an unlink that failed on Monday morning and is noticed on Thursday is past the retry window. Revoke by stored `connection_id`.